**We'd like Claude's memory tool to store data in our database. Do Anthropic's SDKs help, or do we hand-roll everything?**

Four SDKs include a helper for the memory tool (`memory_20250818`) that takes care of the tool interface and the tool-use loop, the cycle of running Claude's requests and returning results. How you plug in depends on the language:

- **Python:** subclass `BetaAbstractMemoryTool`.
- **C#:** subclass `BetaAbstractMemoryTool` as well.
- **TypeScript:** use `betaMemoryTool`.
- **Java:** implement `BetaMemoryToolHandler`.

Your code supplies the storage behind the helper. A database is one option, and files on disk, cloud storage or encrypted files also fit. These helpers sit in each SDK's beta namespace, although the memory tool requires no beta header.